**`model.id`, `version`, `session_id` and related identity fields**

`model.id` and `model.display_name` are fields in the JSON that Claude Code sends on stdin to a status line script, the shell command whose output appears in a bar at the bottom of Claude Code. They give the current model's identifier and display name. In the same payload, `version` is the Claude Code version, `session_id` is the unique session identifier, `transcript_path` is the path to the conversation transcript file, and `output_style.name` names the current output style.

```json
{
  "session_id": "abc123...",
  "transcript_path": "/path/to/transcript.jsonl",
  "model": { "id": "claude-opus-5-5", "display_name": "Opus" },
  "version": "2.1.90",
  "output_style": { "name": "default" }
}
```